Must the replies match character for character? A developer on a film-production scheduling assistant asks this after a teammate proposes adding the shoot name to the confirmation that the app returns whenever Claude saves a note.

They do not have to match. For the memory tool on the Claude API, where the application executes Claude's file operations and reports back, the documented behaviors and return strings are recommendations. Claude reads whatever text the `tool_result` block contains. The recommended success text for `create` is `File created successfully at: {path}`, and a handler whose application needs different wording may return it, with the shoot name appended for instance.

The freedom covers wording and behavior details, not coverage. The client-side handler still has to deal with every memory command, among them `view`, `create`, `str_replace` and `insert`, and it must still reject paths outside `/memories`.